**Design Note: Flags and Environment Variables in a Wrapper Around `ant`**

A wrapper script around the `ant` CLI, the command-line client for the Claude API, has to know which setting applies when a flag and an environment variable overlap. The relationships differ from flag to flag.

| Concern | Flag | Relation to the environment |
| --- | --- | --- |
| Credentials | `--profile` | In the latest `ant`, beats `ANTHROPIC_API_KEY` and `ANTHROPIC_AUTH_TOKEN` |
| Workspace | `--workspace-id` | Equivalent to setting `ANTHROPIC_WORKSPACE_ID` |
| Color | `--color`, `--no-color` | Override `NO_COLOR`, not `FORCE_COLOR` |

**Credentials.** A profile is a named configuration chosen for one command. The wrapper relies on its precedence over the two variables, so it requires the latest version of `ant`.

**Workspace.** Organization-scoped API keys use `--workspace-id` to send a `wrkspc_...` value in the `anthropic-workspace-id` header. The wrapper doesn't add this flag blindly to Admin API commands, because their own `--workspace-id` identifies the workspace they manage.

**Color.** With no flag or variable set, only output bound for a terminal is colored, so piped output needs no extra setting.

**Endpoint.** `--base-url` replaces the API base URL. For Claude Models on Google Cloud (Anthropic managed), the wrapper takes a separate branch that passes neither `--base-url` nor `--workspace-id`. That branch uses `--google-cloud-base-url`, `--google-cloud-workspace-id`, `--google-cloud-project` and `--google-cloud-location`.

**Diagnostics.** A verbose mode forwards `--debug`, which sends the complete HTTP request and response to stderr. Error responses get their own shaping through `--format-error` and `--transform-error`, which behave as `--format` and `--transform` do for normal responses.